**Design note: async tools and preserved thinking on the Claude API**

An async tool is a slow tool whose call is answered immediately with `status: "running"`. That first answer is a running result, and the real output follows afterward as a late result. Such tools need a hand-written loop, because the SDK tool runner (beta) does not support them.

**Loop shape.** An ordinary manual loop on the Messages API continues while `stop_reason` is `tool_use` or `pause_turn`, plus `compaction` when `pause_after_compaction` is set, and it executes tools only at `tool_use`. An async loop has one more rule: at `end_turn` it doesn't exit if a call is still running, since that call's result remains to be sent.

**History handling.** Continuing turns are appended with their complete `response.content`, so no `tool_use` block is lost, and each `tool_result` carries the `tool_use_id` of its call.

**The prefix check.** Preserved thinking involves a prefix check on the request, and changes to earlier content can fail it. Sending running results and late results is safe, as both pass. Edits like these can fail it:

- adding the wait tool entry, or changing it;
- editing a result that sits before a response containing a thinking block;
- following a compaction summary, removing or altering a call that was still running at that point;
- following a compaction summary, removing or altering that call's latest result from before it.

This list gives examples and is not exhaustive. What happens after a failed check is not uniform: the outcome depends on the model, so behavior seen on one model shouldn't be assumed for another.